A developer with Go 1.26.11 or a later version can install Anthropic's Claude Platform command-line tool from source rather than through curl or Homebrew. Go writes the binary to `$(go env GOPATH)/bin`, so that directory has to be part of `PATH`. The two commands below install the `ant` CLI and then extend `PATH`; the second is needed only when the directory is missing from it.

```bash
go install github.com/anthropics/anthropic-cli/v2/cmd/ant@latest
export PATH="$PATH:$(go env GOPATH)/bin"
```